**`503` on a project tags `POST`**

A `503` response to a `POST` request doesn't prove that nothing happened. In the Claude Admin API's project tags feature, which is in beta under the header `ce-project-tags-2026-10-09`, the change might already have been applied when the error came back. The recommended action is still to send the same request again, because a repeat leaves the same result whether or not the first attempt took effect.